**`os.replace` and `_journal_lock` in the result journal**

`os.replace` and `_journal_lock` guard writes to the journal, the JSON file of saved subagent results in Anthropic's Python orchestration mode example for the Claude API. `_journal_lock` is a `threading.Lock`, needed because the fan-out writes from many threads. `os.replace` swaps a fully written `.tmp` file into place and is atomic on POSIX and Windows. Both appear in `journaled(prompt, compute)`:

```python
with _journal_lock:  # fan-out writes from many threads
    journal = _load_journal()
    journal[key] = result
    temp = f"{JOURNAL_PATH}.tmp"
    with open(temp, "w") as file:
        json.dump(journal, file)
    os.replace(temp, JOURNAL_PATH)  # atomic on POSIX and Windows
```